# Design note: a dashboard built on security posture snapshots

**Goal.** A small internal dashboard shows how an organization's security controls change over time, using the Claude API's Compliance API.

**Collection.** A scheduled job runs the call below, authenticating with the Compliance API key as a Bearer token and sending the required version header.

```bash
curl https://api.anthropic.com/v1/compliance/organizations/$ORGANIZATION_ID/security_posture \
    -H 'anthropic-version: 2026-10-21' \
    -H "Authorization: Bearer $ANTHROPIC_COMPLIANCE_API_KEY"
```

**Snapshot key.** Each stored snapshot is keyed on two top-level strings: `organization_id`, the organization's UUID, and `evaluated_at`, a date-time. One timestamp is enough, because `evaluated_at` is the time at which every control in the response was evaluated.

**Labels.** The dashboard shows each control's `status` next to its `rating`, since `status` carries the reason.

For value comparisons it uses four labels. "Meets recommendation" stands for `passed`, "Equal to recommendation" for `matches_profile`, "Stricter than recommendation" for `exceeds_baseline`, and "Looser than recommendation" for `review`.

For manual controls, which only a person can check, `attested_completed` appears as "Attested: Completed" and `attested_accepted_risk` as "Attested: Accepted risk". Both statuses mean that the attestation is in effect.

The status `failed_check_accepted_risk` gets a label of its own, "Check fails, risk accepted". Its automatic check is failing while an accepted risk is in effect. The `passed` rating includes controls with an accepted risk in effect, so a view based on `rating` alone would hide the failing check.

**Gaps.** A control can have no entry in a snapshot, and the dashboard does not display a missing control as a pass.